**Deriving the short preserved thinking lists by subtraction**

Preserved thinking determines which thinking blocks from earlier turns a Claude model can use. Nine models have it, and three platforms list fewer for the Messages API. This plain Python uses display names, not platform model IDs, to express the reduced lists as sets.

```python
full = {
    "Fable 5.2", "Mythos 5.2", "Fable 5.1", "Mythos 5.1",
    "Opus 5.6", "Opus 5.5", "Sonnet 5.6", "Sonnet 5.5", "Haiku 5.5",
}

platform_on_aws = full - {"Mythos 5.2", "Mythos 5.1"}
bedrock = full - {"Fable 5.2", "Mythos 5.2", "Mythos 5.1",
                  "Opus 5.6", "Sonnet 5.6"}
foundry_azure = {"Opus 5.5", "Sonnet 5.6", "Sonnet 5.5", "Haiku 5.5"}

print(len(platform_on_aws), len(bedrock), len(foundry_azure))  # 7 4 4
print(sorted(bedrock & foundry_azure))
# ['Haiku 5.5', 'Opus 5.5', 'Sonnet 5.5']
```

The set `full` is the Claude API's list, and Amazon Bedrock (bedrock-runtime) lists the same nine. Removing the two Claude Mythos models gives Claude Platform on AWS: Claude Fable 5.2 and 5.1, Claude Opus 5.6 and 5.5, Claude Sonnet 5.6 and 5.5, and Claude Haiku 5.5.

Five removals separate Amazon Bedrock from the bedrock-runtime route. Claude Fable 5.2, Claude Mythos 5.2, Claude Mythos 5.1, Claude Opus 5.6, and Claude Sonnet 5.6 are listed only on the latter of those two.

Equal counts hide a difference between the four-model platforms. The intersection shows three shared models: Claude Opus 5.5, Claude Sonnet 5.5, and Claude Haiku 5.5. Amazon Bedrock completes its four with Claude Fable 5.1, whereas Microsoft Foundry (hosted on Azure) completes its four with Claude Sonnet 5.6.